**Support reply: "My third message got a 400, but yesterday three in a row worked"**

Thanks for the report about your Claude Managed Agents integration. Both results are expected, and the session's state explains the difference.

Yesterday's run shows message queuing. You opened the event stream and sent "Summarize the README", "Actually also check the CONTRIBUTING guide" and "And compare the two" without waiting for replies. The server queues user events and processes them in order, so the agent answered all three as one coherent turn. In general you can call `client.beta.sessions.events.send()` at any time, with no need to wait for a particular status.

Two states are exceptions. In them the session takes only settle events, which resolve work already under way: `user.tool_confirmation`, `user.tool_result`, `user.custom_tool_result` and `user.interrupt`.

1. **`stop_reason: requires_action`.** A call is waiting on your client, for a custom tool result or an approval. A `user.message` here returns a 400, although with async tools a session that is waiting on you usually accepts one. Answer the call, then send the message.
2. **`stop_reason: budget_reached`.** The session has paused at its budget. A `user.message` starts new work, so it returns a 400.

You also asked whether `user.interrupt` could clear the block. At a budget pause it cannot. The request succeeds, but the event is ignored, is never persisted and changes nothing. If you started an outcome (the rubric-graded loop begun by `user.define_outcome`), it is not marked as interrupted either. Only outside a budget pause does an interrupt set `span.outcome_evaluation_end.result: "interrupted"`.

Please check the session-level `stop_reason` at the time of the 400 to see which case you hit.